Brand guidelines and style guides almost always live on Google Drive, SharePoint, Notion, Confluence or Box, according to the Brand Voice plugin for Claude Cowork. For that reason, having only Slack, Gong, Granola or Figma connected is not enough, since the plugin counts those as supplementary. With none of the document platforms present (Notion, Confluence, Google Drive, Box, Microsoft 365), Claude is instructed to halt and ask the user to connect at least one document storage platform first. This stop is built into the `/brand-voice:discover-brand` command.